**We're adding a second Docker Compose install of our Claude Enterprise MCP tunnel, and we mirror images internally. I assume it needs a fresh tunnel ID?**

It doesn't. When you install a tunnel that already exists one more time, put the same `TUNNEL_ID` and `TUNNEL_DOMAIN` in the new install's `.env` file as the tunnel already uses.

Your mirror does change the two image variables. If you copied the MCP tunnel release to a private registry, set `PROXY_IMAGE` (the `tunnel-gateway` proxy image) and `TUNNEL_CLIENT_IMAGE` (the `tunnel-client` image) to the addresses of your copies instead of the `us-docker.pkg.dev/anthropic-public-registry` addresses. That registry rule holds for any install, whether it is the tunnel's first or a later one.